While Claude Code refactors a module, Ben reads email in another window and keeps missing the moment it finishes or stops to ask permission. He wants to choose how his terminal gets his attention.

The setting for that is `preferredNotifChannel`. It picks how Claude Code notifies him when a task completes or a permission prompt is waiting. The value is a string, the default is `"auto"`, and it can go in any settings file: user, project, local or managed. In `/config` it appears as **Local notifications**, so Ben can change it there too.

To hear the bell character in whatever terminal he uses, he writes:

```json
{
  "preferredNotifChannel": "terminal_bell"
}
```

A mod's notifications use this same setting, so his choice covers those as well.